Late in a sprint, Arjun has written the event handlers and API calls for his logistics company's Zoom server. He asks what remains before Zoom can deliver events to it.

According to the `rivet-sdk` skill in the partner-built Zoom plugin for Claude, the next step for a Zoom Rivet server has two parts. Rivet is a Node.js framework that bundles Zoom auth handling, webhook receivers and typed API wrappers. In step five of the skill's lifecycle pattern, the server starts its receiver or receivers and exposes its webhook endpoint or endpoints to Zoom. The path that the skill gives is `/zoom/events`. This step follows registering handlers (`webEventConsumer.event(...)` or shortcuts) and implementing API calls through `client.endpoints.*`, so Arjun's order of work matches the pattern.